A chief investment officer has ten minutes before a board call and asks what the bond review will contain and where the headline numbers will be.

For the `/review-fi-portfolio` command in the LSEG Financial Analytics Plugin, a partner-built plugin in Anthropic's anthropics/financial-services repository, the contents and order are set out in advance. The final report presents five things: portfolio summary metrics, composition breakdowns, the cashflow waterfall, a scenario P&L (profit and loss) table with risk contributors, and curve exposure.

On ordering, the command instructs Claude: "Lead with the portfolio summary metrics, then detail composition, cashflows, and risk analysis in sections." The officer should therefore find the summary metrics at the top, and can turn to the later sections for the portfolio's mix, its projected payments and its results under rate shifts.